Discovery in a dispute over a recalled appliance has produced more files than a document review vendor can staff. Its current method is to hire temporary reviewers by the week, and the client has started questioning both the bill and the schedule. The vendor's engineer wonders whether a language model belongs in the pipeline.

The need to review a high volume of documents efficiently and affordably is one of the key signs that Claude suits a legal summarization task. Large-scale review done by hand can be slow and expensive. Claude can process and summarize vast amounts of legal documents rapidly, which significantly reduces the time and cost of that review.

Litigation discovery is one of the tasks where this matters most, along with due diligence and contract analysis, since efficiency is crucial in each. The engineer starts by listing the details every summary should capture, so that Claude has clear direction.